An agent's history has grown too long, and its owner wants to shrink it without triggering `rolling_truncation`, `tail_kept` or `compaction_summary`, the Claude API's labels for client-side trimming that stops replayed thinking from verifying. Handing the work to the server through compaction or context editing is one route. Another stays in the client: write a summary, send it with only the new turn, and resend none of the messages that predate the summary, including the recent tail. That second approach is called simple compaction.